A Claude Fable 5.2 request that is refused just ends unless the developer has opted in to a fallback model. The Claude API does not enable refusal fallbacks on its own. The recommended default for newly written `claude-fable-5-2` code is therefore to opt in by sending the server-side `fallbacks` parameter, a beta feature. In the Anthropic Ruby SDK, it goes on the beta messages call.

```ruby
response = client.beta.messages.create(
  model: :"claude-fable-5-2",
  max_tokens: 16000,
  betas: ["server-side-fallback-2026-07-01"],
  fallbacks: [{model: "claude-opus-4-8"}],
  messages: [{ role: "user", content: "Solve: 27 * 453" }]
)
```